# Evidence Before Numbers: Proving Reachability in Default Attack Surface Reduction

The Claude Security plugin for Claude Code includes an attack-surface-analysis skill. Its first stage, Default Attack Surface Reduction, looks for *candidates*: code that is reachable in a target's default configuration but unused by any default functionality. It then proposes *gates*, small changes that put such code out of an attacker's reach. Every number the stage reports rests on a recorded trace.

File names, documentation and configuration intent are not accepted as proof. The stage tells Claude to follow the actual code path from the entry point to the candidate and to write that path down. Ordering facts get the same treatment. A claim of parse-before-check, meaning that input is parsed before the code checks whether that input type is enabled, must be confirmed in the code before it is made.

Each candidate's record holds five items: the entry point, the authentication required, the interaction required, the code path, and the lines of code (LoC) that become reachable. The records live under findings/ and carry the candidate's id as their name, so any claim can be checked against its trace. When a trace cannot be finished, the candidate is marked unproven, left out of every claim and count, and the report names what blocked the trace.

The results are stated as numbers rather than adjectives. Claude reports the LoC that the gates would make unreachable, found by reading, both absolute and as a percentage of core LoC, and records what was counted as "core", since the percentage means nothing without it. The report also gives the entry points the gates would close out of the total, each candidate's movement along the reachability axes (for example 0-click to 1-click), and what the regression suite covers by functionality, noting that it has not been run.